A finance analyst at a software startup is asked whether hour-long agent runs can be affordable, and whether any such product has real users. StackBlitz's figures for Bolt, its natural-language app builder, speak to both questions. According to Anthropic's case study, StackBlitz sees roughly 90% cache efficiency on the Claude Agent SDK, which reduces inference costs across high-traffic workflows and keeps them manageable across long-running ones. Those long workflows include Bolt's design system generation, an autonomous run averaging about 53 minutes. On usage, the case study reports that more than 10,000 users had uploaded their own design systems to Bolt. Both numbers are StackBlitz's results for Bolt.